Tomás signed in to Claude Code on Monday morning and left his desktop working on a documentation site. On Tuesday he opens his phone to look at the progress and runs into the message `session expired for trusted-device check`.

He is using Remote Control, the Claude Code feature that shows a locally running session in claude.ai/code or the Claude app for iOS and Android. The message relates to Trusted Devices, and it means that his sign-in is more than 18 hours old.

Tomás has two ways to clear it. If he is at the desktop, he runs `/login` in Claude Code. Otherwise, he confirms with Face ID, Touch ID, Windows Hello, or a passkey when claude.ai or the Claude mobile app prompts him to do so.